Reading case files already works for the staff of a sheet-music transcription service. Now one editor must compare a file with its previous copy, and another must upload the team's replies. Their Amazon S3 bucket is customer-owned storage for Enterprise Frontier Safeguards (EFS, in beta), and each job adds permissions to that user's IAM policy on top of read access.

For earlier versions, allow `s3:GetObjectVersion` and `s3:ListBucketVersions`, limited to `transcripts/` and the review prefixes (`review-cases/`, `review-responses/`, `review-summaries/`, `review-notices/`).

For responses, allow `s3:PutObject` on `review-responses/*` and `kms:GenerateDataKey` on the bucket's key.

The second editor should also leave encryption at the bucket's default when uploading. Anthropic can't read a response that was written under another KMS key.